**Q: I installed a marketplace plugin in Claude Cowork and it works, but it doesn't follow our templates or use our definitions. Did I pick the wrong one?**

The mismatch is expected. The skills and connectors inside a plugin from the Anthropic marketplace follow a generic version of the workflow, so treat the plugin as a strong default and not the final answer. Your team has templates, definitions and steps of its own, and any installed plugin can be shaped to match them. To start, go to Customize → Plugins → [Plugin name] in Cowork and click **Customize**. The closer you shape the plugin to your team's real work, the more leverage it gives you.